**Q: I asked Claude to fix typos in a file using the VS Code extension, and it just changed the file. I thought Claude Code always asked for approval before editing. What happened?**

That's the default on Claude Code v2.1.283 or later. Conversations in the Claude Code extension for VS Code start in auto mode, a permission mode in which Claude makes an edit like your typo fix without asking you first. So nothing went wrong, and the belief that every edit waits for approval doesn't match the default on those versions. If you want to approve each edit before it's made, switch to Manual mode, the permission mode meant for that.